A `tool_result` block carries a tool's output back to Claude. In the Claude Cookbook's Pydantic tool use recipe (April 12, 2024, Anthropic Python SDK), it travels in a second `client.messages.create` call that passes the `tools` definitions again. The block sits in the third of three messages, after the original `user_message` and Claude's first reply, `message`. `tool_use` is the tool call from that reply, and `save_note_response`, a Pydantic result object, is converted with `str`.

```python
response = client.messages.create(
    model="claude-opus-5-5",
    max_tokens=4096,
    messages=[
        {"role": "user", "content": user_message},
        {"role": "assistant", "content": message.content},
        {
            "role": "user",
            "content": [
                {
                    "type": "tool_result",
                    "tool_use_id": tool_use.id,
                    "content": str(save_note_response),
                }
            ],
        },
    ],
    tools=tools,
)
```